**Worked example: one scan with the Aikido Security plugin**

Suppose a developer has spent a Claude Code session on a feature, with the Aikido Security plugin installed and configured. During the session, Claude generated eight new files and the developer edited four existing ones. Before going further, the developer types:

```
/aikido:scan
```

This command is meant for this situation: it checks new or modified files for security issues, applies fixes and scans again until the code is clean.

**Which files are scanned?** The developer does not have to list them. The plugin identifies on its own the files that were generated or changed in the session, which here means all twelve. It runs a full security scan, and a request may include up to 50 files, so twelve fit within the limit.

**What does the report show?** Suppose the scan finds two vulnerabilities. For each one, the finding gives its title, its severity, its location and the line numbers involved.

**What happens next?** Because vulnerabilities were found, the plugin applies remediation guidance, that is, advice on how to correct the issue, and then re-scans. If that re-scan shows clean code, the cycle ends after one round. If a problem remains, the plugin applies guidance and re-scans again. The repetition is capped: it happens up to three times, stopping when the code is clean.

Two numbers therefore bound this workflow: 50 files per request and three repetitions of the fix-and-rescan step.